**I copied `ToolUseID = call.ID` from my confirmation code into my custom tool result object. Is that the right property there?** *Working with Claude Managed Agents in C#.*

No. The two reply types in the Managed Agents beta name the call differently. A confirmation, which allows or denies a paused call, uses `ToolUseID` together with a `Result` of `"allow"` or `"deny"`. A custom tool result, which reports what your tool produced, uses `CustomToolUseID` together with `Content` and `IsError`. Both properties take the call event's `ID`.

```csharp
var confirmation = new BetaManagedAgentsUserToolConfirmationEventParams
{
    ToolUseID = call.ID,
    Result = "allow",
};

var result = new BetaManagedAgentsUserCustomToolResultEventParams
{
    CustomToolUseID = call.ID,
    Content = [new BetaManagedAgentsTextBlock { Text = "3 rows updated" }],
    IsError = false,
};
```